**`experimental.cacheTtl` in Claude Code agent frontmatter**

`experimental.cacheTtl` was added to agent frontmatter in Claude Code 2.1.248, released August 27, 2026. It set a prompt cache TTL (time to live) for one particular agent and accepted two values, `"5m"` and `"1h"`. The field had a condition: Claude Code used it when no subagent TTL setting was configured, so it acted as the per-agent value in the absence of that setting.